Restaurant groups that use a menu-translation app keep asking the same question: can the Claude usage appear on their own Claude organization's bill instead of the app maker's? Today the maker pays for every request.

Linked billing on Claude Platform fits this case. The maker builds an OAuth app and keeps a user profile for each restaurant group. A user profile is a record in the maker's own organization that stands for one customer. The restaurant group approves the app once, and that approval creates a connection between the group's Claude organization and one of the maker's profiles. From then on, the product can bill Claude API requests to that organization.

Linked billing is in beta on the Claude API. Claude Platform OAuth is prerelease software that might not be suitable for production use.